**`external_storage_in_workspace_policy` error (HTTP 400)**

`external_storage_in_workspace_policy` is an error code that the Claude API's beta Delete External Storage endpoint returns with HTTP 400, as the value of `error.details.error_code`. It signals that an Enterprise Frontier Safeguards workspace policy lists the External Storage as allowed storage. The storage can't be deleted for as long as the policy lists it.